**Working out which Claude Code onboarding guide an activity refers to**

Looking up a Claude Code team onboarding guide by name does not work with Claude Compliance API records, because the `guide_name` field has been withdrawn and never has a value. Match on the public URL handle from the share link instead, which every `claude_code_team_onboarding_guide_updated` activity carries in the required `guide_short_code`. The guide's tagged ID is a second identifier, found in `guide_id`, but that field is optional and may be null.